**Q: What's the difference between leaving a field out of a Claude refusal fallback entry and setting it to `null`?**

A: In the client-side refusal fallback middleware (beta), an entry describes one retry. An omitted field keeps your request's value, `null` removes the field, and any other value replaces it:

```json
[
  {"model": "claude-opus-5-5", "speed": null},
  {"model": "claude-sonnet-5-5"}
]
```

The first retry goes out without `speed`. The second has your original `speed` again, because each entry is applied to the original request and never to an earlier entry's result. Within `output_config`, the three rules work subfield by subfield. One limit applies to streaming in TypeScript, C#, Java and Ruby: only an entry's `model` and `speed` take effect there.